Two developers at a language school disagree about where to begin adding video lessons. One maintains a newer Next.js site organized under an `app/` folder, and the other maintains an older one organized under `pages/`. Each wonders whether an official sample exists for their layout.

Both can start from the same repository. The official quickstart for the Zoom Video SDK with Next.js is `zoom/videosdk-nextjs-quickstart` on GitHub. The framework reference in the Zoom plugin, a partner-built Claude plugin in Anthropic's knowledge-work-plugins repository, points App Router projects (the `app/` layout) to that repository and Pages Router projects (the `pages/` layout) to its `pages-router` branch:

- App Router: `https://github.com/zoom/videosdk-nextjs-quickstart`
- Pages Router: `https://github.com/zoom/videosdk-nextjs-quickstart/tree/pages-router`

The developer with the older site should open the branch, and the other should use the main repository.